Priya's first compile of a Zoom Meeting SDK program stops at once because Visual Studio cannot find the header files her code asks for. She has the SDK in a folder beside her solution and has installed jsoncpp and curl with the vcpkg package manager.

The Meeting SDK Windows reference of the Zoom plugin, a partner-built Claude plugin in Anthropic's knowledge-work-plugins repository, starts from a new C++ Console Application and fills C/C++ → General → Additional Include Directories with five paths:

```
$(SolutionDir)SDK\$(PlatformTarget)\h
$(SolutionDir)SDK\$(PlatformTarget)\h\meeting_service_components
$(SolutionDir)SDK\$(PlatformTarget)\h\rawdata
C:\vcpkg\packages\jsoncpp_$(PlatformTarget)-windows\include
C:\vcpkg\packages\curl_$(PlatformTarget)-windows\include
```

Three of them belong to the Zoom SDK: the `h` folder and its `meeting_service_components` and `rawdata` subfolders. The last two are the vcpkg include folders for jsoncpp and curl. Priya should check that her SDK sits under `SDK` in the solution directory and that vcpkg is at `C:\vcpkg`, since the paths assume both.